**Document set too large for Claude's context window**

*A case file of related contracts won't fit in one request. Do I have to cut material out?*

You can use meta-summarization instead. This chunking method handles long documents, or many related documents at once, that surpass Claude's context window (the amount of content Claude can work with in one request). It has three steps:

1. Break the text into smaller, manageable chunks.
2. Have Claude summarize each chunk separately.
3. Combine the chunk summaries into a meta-summary, a final summary of the whole.

Every chunk gets processed, so the full set of contracts feeds into the result. Legal summarization often involves this situation, since long documents and bundles of related ones are common in that work.